**Enabling file transfers on Team and Enterprise plans**

Members of a Team or Enterprise plan who want Claude Code to send local files to claude.ai connectors (file transfers, in beta) need an Owner's help on top of the feature's other requirements. The Owner opens **Organization settings > Connectors** and switches on **File uploads to connectors**, although file transfers aren't available to certain organizations. Leaving that switch off gives an Owner no way to stop uploads to Microsoft 365, Gmail or Google Drive.